# Role-Based Access Control in the Zoom Plugin's Authorization Patterns

Role-based access control groups permissions under named roles. The authorization-patterns reference of the partner-built Zoom plugin (anthropics/knowledge-work-plugins repository) demonstrates it for a developer's own backend. Its roles are examples for your application, not Zoom's internal authorization mechanism.

A `ROLES` object defines four roles, each with a description and a list of allowed OAuth scopes (named token permissions). The `admin` role ("Full administrative access") holds the read and write admin scopes for user, meeting, recording and account. The `manager` role ("Manage meetings and view users") holds `user:read:admin`, `meeting:read:admin`, `meeting:write:admin` and `recording:read:admin`. The `user` role ("Manage own meetings and recordings") holds `user:read`, `meeting:read`, `meeting:write` and `recording:read`. The `viewer` role ("View-only access") holds only `meeting:read` and `recording:read`.

Two functions work with roles. The first asks whether a role includes a scope:

```javascript
function roleHasScope(role, requiredScope) {
  const roleConfig = ROLES[role];
  if (!roleConfig) return false;
  return roleConfig.scopes.some(scope => {
    if (scope === requiredScope) return true;
    if (scope.endsWith(':admin')) {
      const baseScope = scope.replace(':admin', '');
      if (baseScope === requiredScope) return true;
    }
    return false;
  });
}
```

An unknown role yields false. A match is either exact or an admin scope standing in for its base form, so `meeting:read:admin` covers `meeting:read`.

The second is Express middleware that guards a route by role name:

```javascript
function requireRole(allowedRoles) {
  return (req, res, next) => {
    const userRole = req.user?.role; // From your auth system
    if (!userRole || !allowedRoles.includes(userRole)) {
      return res.status(403).json({
        error: 'forbidden',
        message: 'Insufficient role permissions',
        required_roles: allowedRoles,
        your_role: userRole || 'none'
      });
    }
    next();
  };
}
```

The role comes from the app's own auth system. A missing or disallowed role produces HTTP 403, and an allowed role passes the request on through `next()`.